**Q: We're moving our Claude API requests to `code_execution_20260521`. Surely I have to rewrite the caller value on all my tools to match the new version?**

No rewrite is needed. In `allowed_callers`, the tool property that restricts who can call a tool, `"code_execution_20260120"` and `"code_execution_20260521"` are both accepted and are interchangeable. A request that uses either version of the code execution tool satisfies tools that list either caller.

A tool with this property therefore stays callable from sandbox code after you declare `code_execution_20260521`:

```json
{
  "allowed_callers": ["code_execution_20260120"]
}
```

The reverse holds too: a tool listing `"code_execution_20260521"` is satisfied by a request that declares `code_execution_20260120`. Under either version, response blocks tag the caller as `code_execution_20260120`.